**Too many grant applications for one chat**

A foundation's developer built an assistant that compares grant applications. It handled ten well, but this round brought four hundred, which is more than one conversation can hold. His workaround is to paste them in batches and merge the notes in a spreadsheet.

Dynamic workflows in Claude Managed Agents (beta) suits a task that is too large for one conversation, such as a review of hundreds of documents. He turns on the `workflows` setting in the agent's `multiagent` block and describes the review he wants. The agent that the session runs then writes a workflow for that work. A workflow is a program: it runs other agents, collects what each one returns, and combines the results. The collecting and merging that he did in the spreadsheet become steps in the program.